**Phished connector: delete tools**

The Phished connector for Claude, listed in the Claude Marketplace, can remove objects from a user's Phished tenant as well as create them. Its delete tools include:

- `delete-activation-report`
- `delete-administrator`
- `delete-allow-block-list-entry`
- `delete-button-response`
- `delete-department`
- `delete-email-branding-template`
- `delete-landing-page`
- `delete-location`
- `delete-smtp-profile`

The part of each name after `delete-` identifies the kind of Phished object that the tool removes from the tenant, the user's own Phished environment.